Getting from a fresh clone to a running Minecraft bot takes three steps before any request is sent: dependencies, game server, bot. The dependency step is `sudo apt-get install -y openjdk-21-jre-headless && cd bot && npm install`, which covers Java 21 and the Node packages. Running `./server.sh &` brings up Minecraft, and the first launch includes a ~50 MB jar download. Finally `node bot.js &` launches the bot. These are the opening commands for the Layer 1 bot server of the Agent Battle workshop in anthropics/cwc-workshops.